**Worked Example: Pricing Evidence and Proposal Documents with GovTribe**

Suppose a contractor's proposal manager is preparing a response to a government solicitation that has just been amended. The manager works in Claude with GovTribe, a plugin from the Claude marketplace on claude.com. GovTribe relies on the GovTribe MCP server to supply workflows for government contracting research, capture, pricing and proposals. The manager has three requests.

**Request 1: "Turn this solicitation and its amendment into a requirement matrix and a compliance checklist."** This fits govtribe-proposal-workflows. That skill converts government solicitations and amendments into compliance checklists, requirement matrices, annotated outlines, proposal workbooks and draft responses, and it is intended for proposal compliance.

**Request 2: "Gather labor rates and staffing evidence for our pricing model."** Here the match is govtribe-pricing-data. According to its description, the skill applies when a user needs GovCon (government contracting) labor rates, line items, staffing, pricing models or price-to-win evidence.

**Request 3: "Now draft our response."** Although the manager has just been working on pricing, govtribe-pricing-data is the wrong skill for this step. Its description reads, "Do not use for broad market research or proposal drafting." The drafting goes back to govtribe-proposal-workflows, which lists draft responses among its outputs.

The same warning would apply had the manager followed the labor-rate request with a broad market research question, since that task is also excluded from govtribe-pricing-data.